Monster descriptions in a dungeon-crawler game come from Claude Sonnet 4.6 on Claude API version `2023-06-01`, with `top_k` set to 40. When the developer adds reasoning so that encounters fit the level design, this combination starts returning a 400 error:

```json
{
  "model": "claude-sonnet-4-6",
  "thinking": {"type": "adaptive"},
  "top_k": 40
}
```

The sampling parameter `top_k` and thinking don't go together. On `2023-06-01`, only four models take `top_k`: Claude Opus 4.6, Sonnet 4.6, Opus 4.5 and Haiku 4.5. They accept 0 or more, and only while thinking is off.

The developer can remove `top_k` and keep thinking, or remove `thinking`, which leaves Claude Sonnet 4.6 with thinking off. Upgrading won't rescue the setting, since Claude 4.7 and later models and Claude Mythos Preview reject `top_k` with a 400 error too.